A tool's result is returned in two forms at once in Anthropic's mcp-builder guide for Node/TypeScript MCP (Model Context Protocol) servers already using v1 of the TypeScript SDK: as serialized text and as a structured object.

```typescript
return {
  content: [{ type: "text", text: JSON.stringify(output) }],
  structuredContent: output
};
```

The text form sits in the `content` array as an item of type `"text"`. The object form, which a code comment in the guide calls the "Modern pattern for structured data", is the `structuredContent` field.